# Headers on Get Project Tag Key

Get Project Tag Key (`GET /v1/organizations/apps/project_tag_keys/{project_tag_key_id}`) in the Claude API defines two header parameters. `anthropic-version` is an optional string. `anthropic-beta` is an array of `AnthropicBeta` values, and for this endpoint it must include `ce-project-tags-2026-10-09`, or the call returns `404`. An example request sends both:

```
anthropic-version: 2026-10-21
anthropic-beta: ce-project-tags-2026-10-09
```

The endpoint is in beta for eligible Claude Enterprise organizations.